**Pre-fetched results and tool results in one conversation**

*So here's my setup: I preload a product overview, but I'd also like Claude to look up pricing with my own search tool when needed. A colleague says the Claude Messages API makes you pick one way of supplying search results. True?*

Your colleague is mistaken. The Messages API accepts `search_result` blocks, which carry your citable content, both directly in a user message and inside a tool result returned by your custom tool. One conversation can use both. Claude cites from either place, and a single answer can cite the overview and the pricing result together.

All search results in a request need the same citation setting, so enable citations on both. Managed Agents differs: it accepts `search_result` blocks only in tool results.